After each scripted review, a tech lead pastes the bug list into the pull request by hand so her teammates can read it.

Claude Code can do that step. The `claude ultrareview` subcommand, which runs the research-preview ultrareview cloud review non-interactively, accepts `--post`:

```bash
claude ultrareview 1234 --post
```

The finished findings appear on the pull request as one plain comment from her GitHub account. This works only when the target is a `github.com` pull request; for any other target, such as a branch, Claude Code ignores the flag and says so. Posting is off unless requested, because `--no-post` is the default. If a wrapper script ends up passing both flags, Claude Code doesn't post. Both `--post` and `--no-post` require Claude Code v2.1.227 or later.